When an employee at a company running Claude Enterprise wants to find information spread over several organizational data sources, and those sources are connected to Claude, one feature can search across them inside Claude. That feature is called Enterprise Search. Its scope is the organization's connected data, which sets it apart from Claude's real-time web search for current information.